Tesla, Nvidia, Apple and the S&P 500 are traded on Hyperliquid alongside gold, oil, Bitcoin, Ethereum, Solana and hundreds of crypto markets. A Claude user who wants to see what the best traders are doing across that whole range can turn to a single marketplace plugin, Coinversa Pulse, whose listing claims coverage of every one of those markets in their Hyperliquid-traded form.